**One tenant, AKS pods and VMs: which lifetime limit?**

*We call the Claude API from AKS pods through Entra Workload Identity, and we're adding VMs with managed identities in the same Microsoft Entra tenant. What should our Anthropic issuer's lifetime setting be?*

Set `max_jwt_lifetime_seconds` on the federation issuer to `86400`, which covers both paths. The two kinds of workload receive tokens with different lifetimes. AKS pods get `client_credentials` tokens that default to 60 to 90 minutes, which fit under the `7500` that the **Connect workload** wizard sets. Managed identity tokens carry up to 24 hours between `iat` and `exp`, so they can exceed that limit and fail the exchange. You can change the value on the **Issuers** tab of the Workload identity page in the Claude Console.